**Q: I've got a handful of skills and connected tools that work well together in Claude Cowork. How do I hand the whole setup to my team?**

Use a plugin. Plugins bundle skills (instruction files for repeatable tasks) and connectors (links to tools like Slack or Jira) so teammates have what they need to get started. You can ask Claude to bundle your own connectors and skills into a custom plugin to share with your team. Going the other direction, you can browse existing plugins or ask Claude to find plugins for your role. At the organization level, plugins are how an admin distributes the standard set across roles.